# How to test whether programmatic tool calling lowers your Claude API token use

Programmatic tool calling has Claude invoke your tools from a script in a code execution container. It works with code execution tool version `code_execution_20260120` or later on supported models such as `claude-sonnet-5-5`. A custom tool becomes callable from code when its `allowed_callers` field includes a code execution tool version.

1. **Pick a representative sample of traffic.** The feature adds a small fixed cost for starting a container and generating a script, and it repays that cost by cutting tool-result tokens and model round trips. Your own traffic shows which side wins.
2. **Run the sample without `allowed_callers`** and record billed input tokens.
3. **Run it again with `allowed_callers`** and record the same measure.
4. **Read the numbers with the counting rule in mind.** Results returned to programmatic calls are left out of input and output token usage. What counts is the final code execution result and Claude's response. The feature is priced the same way as code execution.
5. **Examine the requests that did not improve.** Three patterns fit poorly. In a strictly sequential flow, Claude has to reason about each result before the next call, so the script cannot skip the model round trip. With only a few calls and small responses, particularly on the first turn of a conversation, container and script overhead can outweigh the savings. Tools needing immediate user feedback between calls are the third pattern.
6. **Roll out broadly only after the comparison.**

A negative result is plausible. In Anthropic's internal evaluation on a production Claude model, τ²-bench (airline, retail, telecom), with one or two sequential calls per turn, cost roughly 8 percent more with the feature and produced unchanged scores.